A retailer classifies product reviews overnight in bulk. The developer adds one empty-output request at the top of the bulk job, hoping to load the shared instructions ahead of later work, and that request is refused.

The bulk job is a Message Batches request on the Claude API, and the empty-output request uses `max_tokens: 0`, the setting for prompt cache pre-warming. Pre-warming writes a prompt prefix to the cache without generating a reply. The API rejects `max_tokens: 0` inside Message Batches, for two reasons. Pre-warming exists to lower time-to-first-token, the wait before a reply starts, and that measure doesn't apply to batch processing. A cache entry written during batch processing would also likely expire before the follow-up request runs.

The developer should remove the zero-token request from the batch. Pre-warming belongs with latency-sensitive traffic, such as the retailer's live shopping assistant, sent as an ordinary Messages API request.